**Reading an `ip_allowlist` object field by field**

The Claude Admin API's beta IP allowlist endpoints describe an organization's list of permitted address ranges with one object. A read, `GET /v1/organizations/ip_allowlist` or `client.beta.organization.ip_allowlist.retrieve()` in the Python SDK, returns it:

```json
{
  "type": "ip_allowlist",
  "ip_ranges": ["198.51.100.0/24", "203.0.113.0/24"],
  "ip_ranges_version": "09b7842f4c2732d8848f1d4c2fa72b037903aaa8568c48d3db55a3c7bed395a8",
  "enforcement": {
    "type": "enabled",
    "admin_access": { "type": "any_address" }
  }
}
```

**`ip_ranges`** holds the ranges on the list. After a write with `POST /v1/organizations/ip_allowlist`, the response shows the new ranges sorted as text, whatever order you sent. Adding `2001:db8::/48` to the list above yields `["198.51.100.0/24", "2001:db8::/48", "203.0.113.0/24"]`. A write is all or nothing: every change is saved, or none is.

**`ip_ranges_version`** is a string that identifies this particular list. You pass it back when you write, and the response carries the new list's version. If the version you send no longer matches the stored list and your request would change that list, you get a 409 and nothing is saved. Fetch the list again, reapply your edit, and resend.

**`enforcement`** reports the allowlist's state. Its `type` is `enabled` when the allowlist is on. When the allowlist is off, the whole value is `{ "type": "disabled" }`.

**`enforcement.admin_access`** accompanies the enabled state and shows where the people who manage the allowlist can open the settings page to repair a bad write. Look at it before your first write to confirm that you have a way back in.